A design-workshop facilitator has meeting tools working through Claude and now wants to reach the team's whiteboards and documents. He expects the same server address to handle everything.

The MCP error reference in the partner-built Zoom plugin states that there are three separate surfaces. The Zoom MCP server is at `mcp-us.zoom.us/mcp/zoom/streamable`, the Zoom Docs MCP server is at `mcp.zoom.us/mcp/docs/streamable`, and the Whiteboard MCP server is at `mcp-us.zoom.us/mcp/whiteboard/streamable`. The Docs host lacks the `-us` that the other two have.

Calling the wrong surface is one listed cause of error `-32602`, `Can not found tool: ... in this MCP Server`. For whiteboards, the facilitator turns to the plugin's dedicated Whiteboard MCP skill, which covers Whiteboard-specific auth, scopes and identifier mapping.